After an afternoon of back and forth, Aisha finally has Claude giving solid, cited answers to her three test questions about staging keys, table ownership and slow deploys. Her plan was to save the long prompt in a notes file and paste it in again tomorrow.

Claude Cowork offers a better route: turn the work into a skill, a named and reusable version of what the task has established. Once Claude answers the test questions well, Aisha tells it what to call the skill, in the same task:

```
Make what we've done in this task so far into a skill called /ask-the-company.
```

She then reviews the skill and saves it if Claude hasn't already done so. The order matters here: good answers come first, and the skill is made afterward.